**Q: Honestly, I never know which kind of chart to pick. If I hand /create-viz my numbers and don't say "bar" or "line," what happens?**

A: The create-viz skill in Anthropic's Data Analyst plugin plans for this. When the user hasn't specified a chart type, it tells Claude to recommend one based on the data and the question being asked, and to explain that recommendation briefly. The skill includes a guide that matches data relationships to charts. A trend over time gets a line chart. A comparison across categories gets a bar chart, turned horizontal if there are many categories. A ranking gets a horizontal bar chart. The guide has further rows for distributions, correlations, geographic data and other relationships.